Step 1 of the Common Room `watchlist` skill, "Account Changes", tells Claude to check commonroom_get_catalog for the fields the workspace has and never to guess them. It then runs one commonroom_list_objects query per kind of change. Each query is scoped to the reporting window and to the whole watchlist, either by its segment (`groupSegmentId` or `memberSegmentId`) or by its domains (`companyWebsite`). Apart from the detail lookups for the top accounts, the skill never falls back to one query per account.